**Q: I manage a team that's starting to run several Claude Code sessions per person. Do I just ask each engineer to watch their sessions closely, or is there a better way to keep control?**

Put the controls in the repository. More parallel Claude Code sessions mean more output, so governance has to come from configuration in the repo. Hooks and permission settings kept there apply to all sessions, whether an engineer is running one or several, each in its own Git worktree. Accountability stays with people as well: what a session does is logged and attributed to the engineer who ran it. Engineers still steer and review their sessions, while the repo configuration supplies the rules that every session follows.